The biggest queue at a video game studio's help desk is labeled "Other". A player writes that the sword she bought vanished after a patch, which could be a bug or a purchase problem. The studio's classifier dumps it in "Other", where a person must sort it by hand.

Traditional machine learning systems often struggle with outliers and ambiguous inputs. They frequently misclassify them or default to a catch-all category. Claude is better able to interpret context and nuance in support tickets, which can potentially reduce the number of misrouted or unclassified tickets needing manual intervention. The reduction is a possibility, so the studio should measure it. The developer writes a classification prompt for the Claude API, builds a test set of edge cases such as the vanished sword, and measures routing accuracy on it.